The suggested prompt for a competitive heuristic audit in Claude Cowork is meant to be copied into Claude with the folder of competitor screenshots, own screens and rubric set as the working folder:

```
Run a heuristic audit of these competitors. Score each screen against Nielsen's ten heuristics plus our three custom ones, note where each competitor is stronger or weaker than us, and end with the three patterns worth stealing and the three to avoid.
```

It yields per-screen scores, a comparison with the user's own product and a closing recommendation.